Group plugin access on Claude Enterprise plans exists to enable tools for teams that need them and is not a security boundary, so the most permissive group setting applies. Group spend limits resolve differently: they use the highest or lowest group value according to the "When members have more than one limit" setting (previously "Member limit from groups"). To hard-block a plugin, set its org-wide preference to "Not available" and grant access only to the groups that should have it.